`metadata` is an optional body parameter of the Claude API's beta Update a Credential endpoint, and it works as a patch on the vault credential's existing metadata. Setting a key to a string upserts it, which means the key is added if absent or overwritten if present. Setting a key to null deletes it. Keys omitted from the request are preserved. This body sets `environment`, deletes `owner` and leaves all other keys alone:

```json
{
  "metadata": {
    "environment": "production",
    "owner": null
  }
}
```